**Some health metrics appear in Claude while others are absent**

When part of a person's health data shows up in a Claude conversation and part does not, hardware is one possible cause. Certain data types need a compatible wearable, with Fitbit and Samsung Galaxy Watch as examples. This requirement is among the things to check for the Health Connect feature of Claude for Android, a beta offered to US users who have Android 14 or later and a Pro, Max, or Ultra plan.